**Q: I'm looking through the Code with Claude sessions. What is "Getting more out of Claude Platform" actually about?**

The Code with Claude session "Getting more out of Claude Platform" is organized around three goals, which its description states as "Cut cost, manage context, boost intelligence." Anthropic describes it as a session on putting its latest platform capabilities to work, taught through live demos. The demos cover prompt caching, three techniques for keeping context lean in long-running agents (tool search, programmatic tool calling and compaction), and the advisor strategy.